Rafael is reviewing a plugin that a colleague wants to use in Claude Code. Since their machines have managed settings, he figures the built-in protection makes the review a formality.

The plugin contains a mod, code that runs inside Claude Code, and the built-in guard only blocks it from rewriting a short list of things, such as the system prompt and managed instructions. Beyond that list, a user's mod acts as that user and keeps that user's permissions. It can:

- read and write files, start processes, and make network requests
- rewrite tool calls and the user's prompts
- deny a tool call
- add or remove tools
- draw in the interface

In a session where the guard doesn't load, a user's mod can skip even more checks. Rafael should review the mod as unsandboxed code running under his colleague's account.